A report of 8-12 pages and 3,000-5,000 words is the stated output for the equity research earnings updates produced by the Earnings Reviewer plugin in the Claude marketplace. These fast-turnaround reports examine a company's quarterly results, and they are intended for companies that are already under coverage. Within the plugin, the skill responsible for writing them is named earnings-analysis.